**Q: Tool search for my MCP host: what should results look like?**

Two guidelines apply to a Model Context Protocol (MCP) host that implements progressive discovery, where tool definitions enter the model's context only as needed. First, offer multiple detail levels, and let the model choose among name-only, name-and-description, and full-schema responses. Second, group tools by the server they come from, so the model can reason about related capabilities. With grouping, `salesforce_updateRecord` and `salesforce_upsertRecord` appear together under the Salesforce server. With detail levels, the model can view just those two names, or their descriptions as well, or request the full schema.